**We run a platform on Stripe Connect with subscriptions and a pile of webhooks. Am I right that the Stripe plugin for Claude gives advice on those, beyond basic checkout?**

Yes. The Stripe plugin for Claude provides best-practices guidance in four named areas: checkout flows, subscriptions, webhooks and Connect platforms. Your setup touches at least three of them. While giving that guidance, the plugin helps developers avoid deprecated APIs and follow the patterns that Stripe recommends. It works by connecting Claude to Stripe's MCP server, and its listing in the Claude plugin marketplace on claude.com presents this guidance as part of AI-assisted payment integration development.